Whether an audience meets AI-generated material in the final work is the test that separates one group of AI roles from another. A creative practitioner can ask it of any project by looking at what actually reaches the audience. In Claude Academy's "AI Fluency for Creative Work" course, this question is the one clear dividing line that splits the five Delegation outcomes named No AI, Consultant, Tool Builder, Co-Creator and Medium.